Priya trains new staff at a travel agency and is writing a one-page setup checklist for the Claude app. New hires keep asking what color schemes they can pick from, and she wants to list the real choices so that nobody hunts for a sepia or blue mode that she half remembers from another program.

The setting to put on her checklist is Theme, and it has exactly three options: System, Light, and Dark. Her instructions can read: log in to Claude, click your initials or name in the lower left corner, open Settings > Appearance, and select System, Light, or Dark next to Theme. She should add one note for colleagues who see the older Settings layout, where Theme is under Settings > General.